The standardized charter template in SEP-2149 (created 2025-01-15, Final status) gives every Model Context Protocol (MCP) Working Group and Interest Group the same charter structure, for four reasons. It ensures that all groups address critical governance questions. It makes any group's operations easier for community members to understand. It reduces the overhead of forming new groups. Finally, it creates accountability through explicit documentation.